One long prompt asks a model to judge grant proposals on budget, feasibility, originality and writing, and the foundation's program officer finds the reviews thin on some points. He wonders whether to split the job. Anthropic's "Building Effective AI Agents" guide recommends parallelization, running several AI calls simultaneously, in two cases: when divided subtasks can be processed at the same time for speed, or when multiple perspectives are needed for higher-confidence results. The guide adds that for complex tasks with multiple considerations, AI models generally perform better when each consideration is handled by a separate call, because that allows focused attention on each specific aspect. Applied to his reviews, that means four calls running side by side, one each for budget, feasibility, originality and writing.